Instructions for Claude in a Slack workspace add up: the text from every settings level that sets them is joined, with the broadest level first. Reporting where they come from can therefore involve several levels, or none. The Anthropic Terraform provider gives this as a list in `sources.instructions` of the `anthropic_beta_claude_tag_slack_workspace` data source. It follows the joining order and holds no entries if no level supplies text. The remaining members of `sources` (`enabled`, `environment_id`, `guest_policy`, `model` and `reply_mode`) are single Attributes, while this one is an Attributes List.